A developer at a small training company wants her Windows desktop app, written in C++, to enter a Zoom call on its own, and she is unsure which call comes first. The zoom-meeting-sdk-windows skill, part of the partner-built Zoom plugin in anthropics/knowledge-work-plugins, lays out the order for the Zoom Meeting SDK for Windows. She includes the meeting service header, creates the service, attaches a listener so status changes reach her code, fills a `JoinParam`, and then calls `Join`, comparing the returned `SDKError` with `SDKERR_SUCCESS`.

```cpp
#include <meeting_service_interface.h>
#include "MeetingServiceEventListener.h"

IMeetingService* meetingService = nullptr;

// inside JoinMeeting:
CreateMeetingService(&meetingService);
if (!meetingService) return false;

meetingService->SetEvent(
    new MeetingServiceEventListener(&OnMeetingJoined, &OnMeetingEnds, &OnInMeeting)
);

JoinParam joinParam;
// fill the join parameters

SDKError err = meetingService->Join(joinParam);
if (err != SDKERR_SUCCESS) {
    std::wcout << L"Join failed: " << err << std::endl;
    return false;
}
```

`MeetingServiceEventListener` is her own class, derived from `IMeetingServiceEvent`.